**Estimating token overhead for multi-line output from a slow tool**

One or two extra input tokens for every line of output is the overhead to expect when a long log reaches Claude after its tool call was first answered as still running. A 200-line build log delivered that way gains 200 to 400 tokens. The extra tokens come from the Claude API's async tools feature, which inserts brief wording into late results. It also inserts counted wording into running results, the early answers marked `status: "running"`. Developers have nothing to write or parse for either addition.